For agents built directly on the Messages API, Claude Managed Agents (beta) takes over most of the loop code. The pattern it targets has three parts: repeated calls to `client.messages.create()` in Python (`POST /v1/messages` over HTTP), tool calls that your own code executes, and results that your code appends to the conversation history. The replacement is not total, since your client continues to run any custom tools.